A recipe-clipping app builds its replies to Claude from a fixed template in which every list starts out empty. On steps that open a tab, things work. On quiet steps such as a simple click, the request is rejected.

The empty default is the problem. In the browser use tool (`browser_toolset_20260801`) on the Claude API, the `browser_state` block reports tabs, and its `state_changes` field lists events such as an opened tab or a download. Having nothing to report is expressed by omission, never by an empty value, so an empty `state_changes` array causes an `invalid_request_error`.

The app can drop the field and keep the tab inventory:

```json
{
  "type": "browser_state",
  "tabs": [
    { "tab_id": "tab-1", "title": "Documentation", "url": "https://example.com/docs", "active": true }
  ]
}
```

On an uneventful click it can also leave out the whole block. Successful tab-management results, such as `list_tabs`, still require one.